An operations engineer for a mobile game studio wants a glance at five of the studio's Claude agents. She passes `--limit` to the Anthropic CLI, `ant`, expecting the output to stop early, yet the full list keeps coming.

List endpoints in `ant` auto-paginate: the CLI fetches further pages on its own. `--limit` only sets the server page size, meaning how many results each page holds, so it does not bound the total. The flag that caps the total number of results is `--max-items`:

```sh
ant beta:agents list --max-items 5 --format json
```

The `--format json` part is needed at a terminal. With no `--format`, list commands there open the interactive `explore` interface, which ignores `--max-items` on lists. Agents are a beta resource and sit under the `beta:` prefix.